**Q: Our team reaches Claude through a cloud provider. Where can we actually use message threads?**

As of Anthropic's announcement on November 2, 2026, message threads was available in public beta in four places:

- the native Claude Platform
- Claude Platform on AWS
- Claude in Microsoft Foundry
- Claude Models on Google Cloud (Anthropic managed)

Message threads is the Messages API feature that lets an agent send its conversation once and then send only what is new on each later turn. Standard Claude token rates and existing rate limits apply when you use it.